**Creating and viewing organizations in Claude for Government**

Adding a new organization to a Claude for Government tenant, checking the full set of organizations the tenant already has, or stepping into one organization's admin view are all tasks for a tenant administrator. Each of them is carried out in the tenant admin portal, on the page named Organizations.